`Metric.scale` states the upper bound of a criterion's raw score range in the hillclimb/v2 `state.json` that feeds a hillclimb eval report. Its default depends on the metric's `kind`: binary metrics get 1, while float and judge metrics get 10. Any other range, such as scores out of 5 or out of 100, should be declared explicitly.

```json
{ "id": "coverage", "kind": "float", "scale": 100 }
```